**Finding the scheduled task that consumes the most tokens in Claude Code**

When recurring tasks seem to be using a lot of a plan's limits, Claude Code can rank them by total tokens. The ranking covers `/loop` and other session-scoped scheduled tasks recently run in terminal sessions; the heaviest get individual rows and the others appear as a count. From a row you can read the firing frequency, number of runs, total and per-run tokens, and time of the last run. Look for the Loops part of `/usage`, available from v2.1.242 on Pro, Max, Ultra, Team, and Enterprise plans.